Cooks at a school district complain that the Claude-powered menu planner occasionally stalls for ages. The eval's timing numbers look healthy, yet the app's own logs show that some calls failed and were sent again after a pause.

The mismatch has a known possible cause in an eval hill-climb, the loop that reruns a fixed eval after each change to the app. The runner scaffold's `latency_s` field leaves out retry waits and failed attempts. A task that failed twice and waited between tries carries none of that lost time in the field, so a percentile computed from `results.jsonl` can miss it. When retries may be part of the slow tail (the slowest share of tasks), the developer records the waits and failed attempts separately and reads them next to `latency_s` when comparing configurations.